**`sandbox.autoAllowBashIfSandboxed` from a gateway**

`sandbox.autoAllowBashIfSandboxed` is a Claude Code setting that a gateway's managed settings can turn on. Version 2.1.353, released on December 18, 2026, changed what happens in that situation: Claude Code began asking for approval. The change was stated for the case where the gateway's managed settings are what enable it.